**Evaluating a new Claude product in a Claude Enterprise deployment**

New Claude products arrive regularly, and an organization running Claude Enterprise does not rebuild its deployment for each one. Most of the structure was built around the organization's objectives rather than the state of the products, so it typically carries over unchanged. That covers five things: the organization boundary, the groups and roles, the governance posture, the caps, and the visibility pieces. Carry-over is the usual outcome and not a guarantee, so administrators still re-check each setting against anything new about the surface (the place where people work with Claude).

Three questions are then re-run for every product.

**Who gets it?** This replays the access decision. The administrator considers which groups' daily work calls for the product and in what phase of the rollout they should receive it.

**What does it carry?** A product may bring settings or connectors of its own, in which case the earlier decisions on settings and connectors are run again for it. It may also require more specific grants than the ones in place.

**Does it move risk?** The test is whether the product gives Claude a new kind of reach. Reach can grow in three directions: into a new class of data, with a new degree of autonomy, or in front of new people. When the answer is yes, the organization's risk owner should be consulted.

One edge case falls outside the three questions. A genuinely new kind of product, one that works somewhere the existing controls do not currently look, can add a question of its own. Agent surfaces did this when they added task-scoping to spend guidance. For everything else, the three questions are sufficient.